**The `resumption` parameter**

`resumption` in the beta Messages API determines how a response behaves at a limit. With `{"type": "enabled"}` the turn pauses: a response that stops at `max_tokens`, the server timeout, `pause_turn` or a refusal leaves any incomplete block out of `content`, and `stop_details.resumption` says whether a token continues the turn. With `{"type": "disabled"}`, which is the default, the response ends at the limit and no token is returned.

```json
"resumption": {"type": "enabled"}
```